# Code review: progress reminders for a Claude Fable 5.2 agent

The change under review adds a reminder that nudges Claude Fable 5.2 to update the user after several quiet tool-calling steps on the Claude API. Its description reads:

```text
- thinking.display stays at "omitted"
- a step is silent if it has no text block and no thinking block with text
- the reminder is appended after the latest tool results
- old reminders are stripped from messages before the next request
```

**On the display setting.** The definition of a silent step is correct, but it can't be evaluated properly at `"omitted"`, where all `thinking` blocks arrive empty. Claude Fable 5.2 returns its between-tool updates as `thinking` blocks, so steps with an update would look silent. Switch to `"summarized"` or to `"updates"` (beta, `thinking-display-updates-2026-08-18` header).

**On placement.** After the latest tool results is right. Send the reminder as a turn-scoped system message with `clear_at: "next_user_message"`, include the beta header `mid-conversation-system-clear-at-2026-08-21`, and use text such as "The user hasn't heard from you in a while: say in a few words what you're doing, then continue."

**On stripping.** This blocks approval. Removing an earlier reminder changes a past turn, which invalidates the thinking blocks following it, and rewording one has the same effect. Leave each reminder untouched in `messages`.

**On portability.** The technique depends on mid-conversation system messages. For a platform without them, add a fallback sentence to the system prompt of new conversations: "Every few tool calls, give the user a one-line update on where things stand." Anthropic's tests on workflow automation tasks showed it cutting most long silent stretches for Claude Fable 5.2.